Only a user's own workspace and account book fall within reach when that user brings this healthcare and life sciences sales intelligence into Claude, because access is scoped to those two things. Using the connection also depends on holding an account with the product. Both conditions appear in the Claude marketplace listing for Revealed, which closes its description with the words "Requires a Revealed account."